**What exactly is an "organization webhook" on Claude Platform? I'd like to be told when something breaks at the org level instead of checking by hand.**

That is what the feature is for. An organization webhook endpoint is a URL of yours where Anthropic sends events about your organization. One example is an event reporting that an encryption key has stopped working.

You manage endpoints with the Admin API, under this path:

```
/v1/organizations/webhooks
```

The Claude Console can also manage endpoints, but only for some event types. Organization webhooks are in beta on the Claude API, and the beta header is `webhooks-2026-10-07`.